Lucía automates issue labeling with a Python job that runs on a pool of workers, each with the repository at a different path. The workers send the same instructions but don't share a cached system prompt.

The Python Claude Agent SDK (`claude-agent-sdk` v0.1.58 or later) handles this on the `claude_code` preset, which is the Claude Code CLI's system prompt. She keeps one shared `append` block and adds `exclude_dynamic_sections`:

```python
from claude_agent_sdk import ClaudeAgentOptions

options = ClaudeAgentOptions(
    system_prompt={
        "type": "preset",
        "preset": "claude_code",
        "append": "You operate Acme's internal triage workflow. Label issues by component and severity.",
        "exclude_dynamic_sections": True,
    },
)
```

She passes `options` to `query()`. The path-dependent auto memory location leaves the system prompt for the first user message, so every worker with this configuration reuses the same cache entry. Instructions carry marginally less weight in a user message, so Claude may follow its auto memory guidance less consistently.